**Four places document data can come from**

Encoded data, a previously uploaded file, plain text or a URL to fetch: the schema lists four origins for a document in the user message that a session receives after creation. The Anthropic Terraform provider calls them `base64`, `file`, `text` and `url`. In the `anthropic_beta_deployments` data source they are the read-only variants of `source`, under `items.initial_events.user_message.content.document`.

```text
document
  source
    base64
    file
    text
    url
```